Two actions in escalation handling call for a human look first: merging tickets and sending a customer reply. When the duplicate flag or the reply text came from Claude Tag during triage, the support agent's check is simple. Open the matched ticket, read through the drafted response, and only then merge or send. This review applies to the escalations Claude Tag triages in a support team's channel.